## Treating file details from Claude as unverified

The name, type, size, and hash that describe an uploaded file reach an MCP server as unverified values, so the server shouldn't take any of them as correct. That includes the hash, a SHA-256 of the bytes written in unpadded base64url, which becomes dependable once the server has verified it. In a file argument (an argument marked with `x-mcp-file`), this hash is the `digest` field, an object with `algorithm` set to `"sha-256"` and a string `value`. It belongs to Claude connector uploads under `io.modelcontextprotocol/files`, an experimental extension.